A tablet went missing from a veterinary clinic, and the group's support developer used an internal tool to log its owner out of Claude on every device. The tool also appends a row to a homemade spreadsheet, and the practice director asks whether Claude keeps its own record.

It does. In a Claude Enterprise organization, the Admin API request that signs a member out everywhere (in beta) leaves an event each time it completes. The event is named `org_user_trusted_devices_revoked`, and it appears in the audit log export that owners download in claude.ai.

The **Sign out everywhere** action on the Members page records that same event, so searching the export for the one name finds sign-outs made through the API and through the page. A request that stops partway is not written to the audit log.